**The portable core of the Claude platform**

Claude is offered on five platforms: the first-party Claude API, Claude Platform on AWS (operated by Anthropic), Amazon Bedrock, Google Cloud Vertex AI and Microsoft Foundry. A large group of features is generally available (GA) on each of them. That group covers Messages, streaming, tool use, PDF input, adaptive thinking and effort, extended thinking, prompt caching with 5m and 1h lifetimes, token counting, citations, search results content blocks and 1M context windows. The client-implemented bash, text editor and memory tools belong to it as well, and so do async tools, which apply to custom tools only.

Three more features are GA on all five platforms but carry a condition. Structured outputs and strict tool use are unavailable for Claude Fable or Claude Mythos models in a CMEK organization. Automatic prompt caching fails on Bedrock's `bedrock-runtime` endpoint, where a top-level `cache_control` draws a 400 and explicit breakpoints have to be used. Fine-grained tool streaming is documented through `eager_input_streaming` for every model on Bedrock, yet older deployments there (Opus 4.5/4.6, Sonnet 4.0/4.5, Haiku 4.5) have answered the field with a 400.

Compaction and context editing reach all five platforms too, at beta status everywhere.

The Bedrock entries need extra care for Claude Fable 5.2 and Claude Mythos 5.2. Bedrock serves those two models only on `bedrock-runtime`, so general Bedrock availability does not settle what they support, and token counting for them is unconfirmed there. Claude Opus 5.6 and Claude Sonnet 5.6 are likewise on `bedrock-runtime` only, so that endpoint's documentation should be checked for them.